No change to pricing accompanied the move of Anthropic's research product into Claude on web and desktop. Subscribers on paid Claude plans had it included, and it carried beta status. Those were the availability terms Anthropic stated on December 15, 2026, for Claude Science as it left its standalone app.